**How access to Chat and Cowork unified is checked**

Chat and Cowork unified, the Enterprise setting behind the new unified Claude experience that merges chat and Cowork, is enforced on every request a member makes. Because of this per-request check, two admin actions end a member's access: removing the member's role, or turning the Chat and Cowork unified setting off. In either case the member loses the new unified Claude experience.